**I'm writing a guard hook for Claude Code that trusts `session_root_dir`. That's the folder I approved, so it's safe to treat it as such, right?**

That assumption is wrong. `session_root_dir` gives the absolute path of the directory the session works from, but Claude can move the session itself. The field's value is therefore no evidence that you approved that directory.

Your guard also has to handle the missing case. The field requires Claude Code v2.1.359 or later, so earlier versions don't send it. If your hook blocks actions based on `session_root_dir`, write it so that it also blocks when the field is absent from the JSON input, and a missing value never counts as a pass.